The team behind a video-subtitling service built its agents at different times. The lead agent and the timing helper have a geography set in their model settings, while an older translation helper never had one. Saving the lead agent with all of them listed returns a 400 validation error.

Inference geography in a Claude Managed Agents (beta) multiagent setup is all or nothing. The lead agent and every agent in its `subagents.predefined_agents` and `workflows.predefined_agents` lists must set the same `inference_geo` in their definition's `model`, or none of them can set it. An unpinned agent beside pinned ones is a mismatch, in either list.

Either give the translation helper the same `inference_geo` and list that version, or remove the pin from all three. The check runs when the agent is saved and also when a session-create override changes any pin.